Weather for Paris, London and Tokyo means three lookups, and a developer using the Claude API may want Claude to request them in one response. The user message itself can say so directly: "Please use parallel tool calls to get the weather for Paris, London, and Tokyo at the same time." Naming the feature like this is the explicit style of user message prompting, which raises the likelihood of parallel tool use.